**Security center in Claude Enterprise: can I hand the results to an auditor?**

Yes, the page can be downloaded as a report for auditors. Owners and the Primary Owner, the roles that can open the security center, can download it. The security center is a page in Organization settings, in beta for Claude Enterprise since November 5, 2026, that compares an organization's security settings for chat, Cowork, and Claude Code with Anthropic's configuration best practices. Anthropic describes the security center as guidance, not a certification or a guarantee of compliance with any law or standard.